**Q: We want to leave a cloud credential in our managed settings, but it stops Claude Code from using our Enterprise Admin Console connection. Is there a fix besides removing it?**

Yes, under conditions. This conflict happens when the console's base URL isn't the provider's own service address, and you can resolve it by setting that same address in the computer's managed settings:

```json
{
  "env": {
    "ANTHROPIC_BEDROCK_BASE_URL": "https://bedrock-proxy.example.com"
  }
}
```

On Microsoft Foundry, set `ANTHROPIC_FOUNDRY_BASE_URL` in place of `ANTHROPIC_FOUNDRY_RESOURCE`. Then ask developers to start Claude Code again.

The option works only if the connection's **Credential kind** isn't **Identity provider sign-in (OIDC)**, and only if custom request headers are set neither in the managed settings nor on the **Connection** page. Otherwise, remove the credential.